Eight parts make up the body of a change request produced by Anthropic's Operations plugin, beginning with Description and Business Justification, continuing through Impact Analysis, Risk Assessment, Implementation Plan and Communication Plan, and ending with Rollback Plan and Approvals Required. Above them, a header records the title, requester and date, a priority (Critical, High, Medium or Low) and a status (Draft, Pending Approval, Approved, In Progress or Complete). This markdown layout is the output template of the `/change-request` skill.